Who runs Terraform decides how the Anthropic Terraform provider should authenticate to the Claude API. When you type the commands yourself in a terminal session, sign in first with `ant auth login` and let the provider use the resulting profile. When a CI job or some other automated process runs them, the recommended method is Workload Identity Federation, in which the workload presents its own identity token.